**Q: What do I tell Claude Code to get my standalone Claude Science app chats out as readable files?**

If you can't add them at claude.ai/move-claude-science and you're allowed to use Claude Code with them, fully quit the app, start Claude Code on the same machine, and paste this:

```text
Export all my Claude Science app chats from the operon-cli.db files in ~/.claude-science/orgs, and in the data_dir of ~/.claude-science/config.toml if it has one, to Markdown in a new folder, and copy my saved files there under the names they have in the app, if my disk has room for them. Work from copies, including any -wal files, and don't change the originals. On Windows, you can read them with the built-in winsqlite3.dll.
```

The prompt asks for Markdown chats in a new folder, plus your saved files under their in-app names when disk space allows, with the originals left unchanged. Add your data folder's path if you started the app with `--data-dir` or `--config`.